**Change plan: adopting a custom SPIFFE ID template under Idira SWA**

Our Python services reach the Claude API with Workload Identity Federation, which trades a JWT-SVID (the short-lived token that Idira Secure Workload Access, SWA, issues with a workload's SPIFFE ID) for an Anthropic access token. The services fetch the token through a token provider function instead of a file. A new ID template will add pod names, so the federation rules change.

**Step 1: write rules from the template.** Create each rule with the ID that the template is expected to produce.

- *Pod or container name last:* replace it with `*`, as in `spiffe://prod.example.com/k8s-nodegroup/ns/my-namespace/sa/my-service-account/*`. Without the `/` before `*`, the rule also matches `my-service-account-2`.
- *Name earlier in the ID:* put the `*` at that position in `subject_prefix` and add a `condition` that checks the remainder.

A `subject_prefix` that ends in `*` admits every workload whose ID starts with the prefix, which is why the second case needs its `condition`.

**Step 2: confirm the real ID.** In the application container, set the socket path and fetch a token with py-spiffe:

```bash
export SPIFFE_ENDPOINT_SOCKET="unix:///tmp/swa-agent/public/api.sock"
python3 - <<'PY'
import base64, json
from spiffe import JwtSource

with JwtSource() as source:
    svid = source.fetch_svid(audience={"https://api.anthropic.com"})
payload = svid.token.split(".")[1]
claims = json.loads(base64.urlsafe_b64decode(payload + "=" * (-len(payload) % 4)))
print("iss:", claims["iss"])
print("sub:", claims["sub"])
print("aud:", claims["aud"])
print("lifetime (seconds):", claims["exp"] - claims["iat"])
PY
```

The printed `sub` should be an ID that the rule matches.

**Known risk.** SWA issues no JWT-SVID to a debug container or host shell that the node group's policy doesn't match, so the check has to run where the service runs.